**Q: A colleague told me that an ID in the Tres chart of accounts data might match a subsidiary or a NetSuite department as well as a real account, so some types have to be filtered out. True?**

Your colleague is right. The tres-erp-rule-suggestions skill in the TRES Finance plugin, which guides the creation of ERP accounting rules, notes that the same internal ID can exist for both an account and a non-account entity. For that reason it tells Claude to always exclude three non-account types when looking up accounts:

- `subsidiary`
- `netsuite_class`
- `netsuite_department`

The exclusion applies to every account lookup, not only to cases where a duplicate ID has already been spotted.